Windsor.ai for Paid Media, a Claude marketplace plugin for ad campaigns, publishes the names of its tools on its listing. Among them are `list_actions`, `execute_action`, `get_data`, `get_fields`, `get_options`, `get_connectors`, `get_connector_authorization_url`, `get_connector_connect_info`, `get_custom_fields`, `create_custom_field` and `upload_files`. The plugin creates, manages and reports on campaigns in Google Ads, Meta Ads, TikTok Ads, LinkedIn Ads, Microsoft Ads and Amazon Ads.